A podcast show-notes generator checks each Claude API response against a hand-written schema and discards anything containing an unrecognized key. The developer reasoned that an unchanged `anthropic-version` header, which selects the API version, means responses frozen in every detail.

A version does not promise that. Anthropic preserves a version's existing input and output parameters, yet within that same version it may:

* add optional inputs,
* add values to the output,
* change the conditions under which specific error types occur,
* add variants to enum-like output values, meaning values drawn from a list of names, such as streaming event types.

The validator should therefore require only the fields that the generator reads and let extra ones pass. Any branch on an enum-like value needs a default case. The error handling should also avoid assuming that a given error type will always be triggered by exactly the same conditions.